At a small animation studio, everything lives on one network drive that every workstation mounts. Elif, the pipeline technician, wants the artists to get her Claude Code plugins without setting up a repository or a web server.

Claude Code accepts a directory on a shared filesystem as the host for a plugin marketplace, the `marketplace.json` catalog from which users install plugins. Elif keeps the marketplace in a directory on the drive, and each artist passes that directory's path to the add command in a Claude Code session:

```
/plugin marketplace add /Volumes/shared/claude-plugins
```

The requirement on the user's side is read access to that path. Before announcing the command, Elif should check that the artists' accounts can read the directory.